Gainsight (CS) is a listing in the Claude marketplace, found at claude.com/marketplace/plugins/gainsight-cs. It connects Claude directly to Gainsight CS. The listing's tagline is "Query, write back and automate with real-time CS data." Those three verbs match what the rest of the listing describes: asking questions about customer data, making changes that are saved to Gainsight, and running multi-step workflows. An "Add to Claude" link appears on the page.